**Q: We have an old Python codebase with nothing listing which files rely on which. If I want agents to port it in parallel, how do I figure out the order?**

You need a dependency map, part of step 1 in Anthropic's code migration process (July 16, 2026). It shows which files to migrate first and which to keep in the same batch. Some languages and codebases have explicit manifests that make this easy. Legacy codebases and many popular languages, such as C/C++ and Python, need their dependencies discovered and mapped.

Claude Code can deploy agents to create and run a deterministic script that produces the map. The prompt in Anthropic's Migration starter kit uses a workflow to create a review-and-fix loop. That kit is a generalized template, not what the Bun or TypeScript ports ran on.